**Q: I maintain a PHP service and sometimes need the raw response from the Claude API. What does Anthropic's SDK offer, and do setters insist on model objects?**

Version 0.5.0 of the Anthropic PHP SDK (anthropic-sdk-php), released on 2026-01-30, addressed both points. It added a `BaseResponse` class for accessing raw responses, and it split services into normal and raw types. Setters were also changed to allow both model class instances and arrays, so a model object is not the only option.

Idempotency header support arrived in the same release. Upgrading from an earlier version takes some care, because 0.5.0 also had breaking changes: `omittable` was replaced with `null`, and all class properties became camel-cased.